**Q: Each of our Claude Managed Agents sessions gets its own self-hosted sandbox. Don't we have to map the memory folders out to the host so that memories outlive the sandbox?**

You don't. The memory store holds the lasting copy of every memory, and the files in the sandbox are a local copy that your worker downloads and syncs back. Bind-mounting the memory directories to the host is therefore unnecessary.

What the sandbox-per-session pattern does require is a writable `/mnt/memory` in the sandbox image. Provide only that parent directory, because the worker creates each store's directory beneath it and fails the work item if something is already there. This feature is in beta on the Claude API.